Halfway through typing out `docs.example.com`, `help.example.com` and `status.example.com`, an engineer building an appliance-installation helper wonders whether every address of the manufacturer needs its own entry.

It doesn't. On a self-hosted Claude Managed Agents server, the setting `web_tools.allowed_domains` limits agents to the domains in the list and their subdomains. A single entry for `example.com` therefore covers all three addresses. The engineer adds the setting to the settings file and applies the change; doing so also turns on the web tools, `web_search` and `web_fetch`.

The limit holds for every agent on the server, so other teams' agents are confined to the same domains, and the server refuses to save an agent that lists a domain outside them. The list doesn't restrict search queries, which are still sent to the search service.